Before answering any diner, a restaurant-reservation agent on the Claude API will now also check the weather, because a manager thought patio advice would be a pleasant touch. The developer expects a negligible cost change, since the instruction is a single sentence.

The sentence is cheap, but the step it adds may not be. A tool round is one cycle in which Claude calls a tool and continues with the result. In one measured cost decomposition, a single extra tool round added roughly a third of the per-case cost, whereas longer inert prompt text was nearly free when cached.

The developer can run the reservation eval twice, with the weather step as the only difference, and compare cost per case. One third came from a single decomposition, so it signals the likely scale and needs re-measuring on this agent.